`{"command": "<string>"}` is the input that asks a Claude API bash tool (`bash_20250124`) handler to run a shell command. The handler executes the string and returns stdout and stderr combined as the result. Because the string is untrusted model output, execution happens in an isolated environment: a container, a VM or a restricted user account. The handler also sets timeouts and resource limits, and it logs every command.

```json
{"command": "ls"}
```